**Q: I'm writing my MCP App in React. I've seen vanilla examples that call `app.connect()` by hand. Do I need to do that in an effect somewhere, and where do my handlers go?**

In React you use the `useApp` hook from `@modelcontextprotocol/ext-apps/react`, which takes care of connecting to Claude Desktop automatically. Handlers should be registered before the connection is made, and the place for them is the hook's `onAppCreated` callback:

```javascript
import { useApp } from "@modelcontextprotocol/ext-apps/react";

function MyComponent() {
  const { app } = useApp({
    appInfo: { name: "My App", version: "1.0.0" },
    capabilities: {},
    onAppCreated: (app) => {
      app.ontoolresult = (result) => {
        // Handle tool results
      };
    }
  });
}
```

The name and version go in `appInfo`, next to a `capabilities` object. The callback receives the `app` instance, and you assign `app.ontoolresult` on it.